Connecting Claude to an OAuth-protected Model Context Protocol (MCP) server starts outside the Claude API. The developer first finishes the OAuth flow to get an access token, and later refreshes that token whenever necessary. Once the token is in hand, the MCP connector (beta) takes it on the Messages API request, inside the server's entry in `mcp_servers`, as the value of `authorization_token`.